The cash-flow-snapshot skill in Anthropic's Small Business plugin lists two reference files in its reference table, each with a condition for loading. Claude is to load `reference/gotchas.md` when a connector returns unexpected data or when variance is extreme. It is to load `reference/examples/worked-example.md` when modeling the output format for a new data shape.